Seven days is the response window, and it counts from the time Anthropic sends the item, not from the time someone on your team opens it. For that reason, an organization running the beta Enterprise Frontier Safeguards on Claude Models on Google Cloud (Anthropic managed) should keep watch on its storage bucket. The item that starts this 7-day period, and that your own reviewers handle, is a Safety Case.